Tournament organisers for an esports league approve match forfeits from either a web panel or a phone. The developer stores each answer with plain assignment, so whichever one the code read last flips the outcome.

For Claude Managed Agents, Anthropic's Python reference loop (Python 3.11+, `anthropic` 2.19.0+) lets the earliest processed `user.tool_confirmation` event decide, whoever sent it. `setdefault` writes only when the call has no recorded state:

```python
case "user.tool_confirmation":
    states.setdefault(event.tool_use_id, event.result)
case "user.custom_tool_result":
    states[event.custom_tool_use_id] = "closed"
```

Later confirmations change nothing. Result events are different: they use direct assignment and always replace the state with `"closed"`.

"Whoever sent it" includes a script that can use an API key, a Claude API access token or a self-hosted worker's cloud credentials, so keep those away from it. If that isn't possible, record the organiser's answer before sending it, and run a call in the `ask` state only when that record allows it.